**`allow` on the eleven send and calendar tools**

`allow`, set in the local Microsoft 365 connector's `toolPolicy`, changes a default in Claude Desktop: normally Claude asks the user before each call to one of the eight send tools, `outlook_delete_event`, `outlook_respond_to_event`, or `outlook_set_vacation`. With `allow`, Auto mode's safety classifier decides instead in tasks running in Auto mode. In tasks in Manual or Accept edits mode, and in every Chat conversation, Claude calls the tool with no prompt and no classifier check. That applies to every user who gets the entry.